Research data of all types can be combined regardless of the platform used to capture it, Anthropic's case study says of Quillit, a Claude-powered product that Civicom developed for qualitative market researchers. A client quoted in the case study praised two related points: support for multiple file types, and being able to segment responses easily with a single file in Quillit.